To keep her command short, Yuki is trimming flags from the line that makes a Google Cloud encryption key for her library's Claude-powered book-recommendation service. She wants to know what happens if the protection flag goes.

The command still produces a key, but one with software protection. For Claude's customer-managed encryption keys (CMEK) on Google Cloud KMS, Anthropic strongly recommends HSM protection, so the flag is worth keeping. The full gcloud CLI command is:

```bash
gcloud kms keys create <your-key-name> \
  --project=<your-project-id> \
  --location=<region> \
  --keyring=<your-keyring-name> \
  --purpose=encryption \
  --protection-level=hsm \
  --labels=anthropic-org-<ORGANIZATION_UUID>=true
```

Yuki fills in her Google Cloud project ID, the key's location (such as `us-east5`), the key ring name and a key name. `<ORGANIZATION_UUID>` is her Anthropic organization ID in lowercase, without the `org_` prefix. The `--labels` flag stays, because verification in Claude fails without that label.